**Q: What's the name for "how long before the user sees anything" in a Claude app, and what counts as anything?**

That metric is time to first output (TTFT), which also goes by time to first visible output. The clock stops when the first text or the first tool call appears, and it stops only after any thinking Claude does beforehand, so thinking time counts as part of the wait. TTFT is the best fit when someone watches the response stream in. One exception applies to voice applications on the Claude API: there you count the first text only, since a tool call isn't speech. If what you care about is when the entire task finishes, use time to last token (TTLT) instead.